**Q: In a webinar embedded with Zoom's Web Meeting SDK, how can I tell whether someone is presenting or just in the audience?**

Check the user's role when the `user-updated` event fires. The pattern in the webinars reference of the Zoom plugin for Claude (Anthropic's knowledge-work-plugins repository) takes `userId` from the event payload and fetches the user with `client.getUser(userId)`. If `user.isHost` is true, the user is the host. Otherwise, `user.userRole === 'panelist'` marks a panelist, and anyone else is treated as an attendee.

```javascript
client.on('user-updated', (payload) => {
  const { userId } = payload;
  const user = client.getUser(userId);

  if (user.isHost) {
    console.log('User is host');
  } else if (user.userRole === 'panelist') {
    console.log('User is panelist');
  } else {
    console.log('User is attendee');
  }
});
```